Deterministic checks and integration with external tools are the two jobs for which script-running command hooks should be reserved in a Claude Code plugin. The case made for prompt-based hooks, where an LLM applies written criteria, is that migrating to them improves a plugin's maintainability, flexibility and power. Both positions are the stated conclusion of the hook migration guide in Anthropic's plugin-dev toolkit, found in the anthropics/claude-plugins-official repository.